One request is enough to remove an uploaded Agent Skill from the Claude API together with its whole version history. Versions do not outlive their Skill, so a `skver_...` version ID that production Messages API requests have pinned is gone once the parent Skill is deleted. Check what still refers to the custom Skill, meaning the bundle of `SKILL.md` and supporting files you uploaded, before removing it. The Python SDK method for the job is `client.skills.delete`, and its argument is the Skill's ID:

```python
client = anthropic.Anthropic()
client.skills.delete(skill_id="skill_01AbCdEfGhIjKlMnOpQrStUv")
```